**400 when archiving a service account**

*Archive call on a Claude API service account returns 400. Token has `org:admin`. Why?*

Check your federation rules. The beta Archive Service Account endpoint (`POST /v1/organizations/service_accounts/{service_account_id}/archive`) rejects the request with HTTP 400 if any live federation rule, meaning one that is not archived, still targets that service account. Issuer archival behaves the same way.

You have two ways to clear the block. Archive the federation rules that point at the account, or change their target to another service account. Once no live rule targets it, send the archive request again. Only live rules count toward this check, so rules that are already archived do not stand in the way.